**Q: Which channels, tools and recurring jobs go into a Claude Tag "Company brain"?**

"Company brain" is the name that the Claude Tag guide for startups (November 13, 2026) gives to using Claude in Slack to answer a team's questions about internal knowledge. The guide's example setup places Claude in three channels: #ask-anything, #company-wiki and #product-questions. It lists connectors for GitHub, Notion, Google Drive, Linear, Jira, Confluence, Granola and Metabase. For threads and routines, the example keeps one question per thread and adds decision log updates, a weekly stale doc check and a repeat questions recap.